**How the workspace is identified on AWS and on Google Cloud**

The workspace ID travels in a different place depending on the platform that carries a call to Create a Memory, the beta Claude API endpoint for adding a text document to a memory store. Anthropic's Claude Platform on AWS example sends it as a header:

```bash
-H "anthropic-workspace-id: $ANTHROPIC_AWS_WORKSPACE_ID"
```

The Google Cloud (Anthropic managed) example omits that header and writes the workspace into the URL, next to the Google Cloud project:

```
/v1/projects/$ANTHROPIC_GOOGLE_CLOUD_PROJECT/locations/global/workspaces/$ANTHROPIC_GOOGLE_CLOUD_WORKSPACE_ID/invoke
```

The project comes from `$ANTHROPIC_GOOGLE_CLOUD_PROJECT` and the workspace from `$ANTHROPIC_GOOGLE_CLOUD_WORKSPACE_ID`.